**Script output as a driver of model requests**

Script output is whatever a running script gives back in a Claude Managed Agents (beta) session with async tools, where the agent makes its tool calls from short scripts that it writes. Every time a script gives output, the agent can read that output in a new model request. Output is therefore a possible source of additional model requests, and one of the ways that async tools can add token costs to a session.